**Q: I made a fresh key in my cloud, went to hook it up to Anthropic, clicked Verify, and it failed the check. Is there something the key itself needs to have on it?**

Check whether the key carries your Anthropic organization ID. With customer-managed encryption keys (CMEK), that ID is what ties a key to your organization, and a key lacking it fails Anthropic's check at **Verify**. On Claude Enterprise the same check runs when you click **Add**.

Where the ID goes depends on your key management service: it is placed in a key policy condition, a label, or a tag. One exception is Claude Platform on AWS, where the key policy names your AWS account in place of the organization ID.